Before paying for anything, a high school history teacher wants to know which models he gets at no cost, and whether a paid tier lists more room for long readings. Anthropic's pricing page shows that Claude Sonnet and Claude Haiku come with every plan: Free, Pro, Max, Ultra, Team and both Enterprise plans. Claude Opus is on every plan except Free, so access to Opus starts with Pro among the individual plans.

The context window, the amount of material a model can hold in view at once, has the same entry in every column: "Up to 1M varies by model." Free and the paid plans share that listed ceiling, and the actual size depends on which model he picks. He can start on Free with Sonnet and Haiku, and he needs a paid plan if he wants Opus.